Maintainers of an open-source charting library keep their release checklist and changelog rules next to the code. Each time they start a Claude Managed Agents session, a script pastes those instructions into the first message, and the copies drift from the originals.

Since August 7, 2026, Claude Managed Agents sessions can load skills from a GitHub repository. When a session mounts a repository, any skills in its root `.claude/skills` directory are discovered automatically at session start and are available to the agent for that session.

The maintainers package the checklist and rules as skills under `.claude/skills` at the repository root, then mount the repository in the session. Two details matter: the directory has to be the root one, and discovery happens when the session starts.